Lena's MCP client throws an error against one HTTP server. The server's rejection asks for a permission that does not appear in its published list, and her code checks that every requested permission is on that list.

That check breaks a rule of MCP authorization (specification version 2026-07-28). Two sets of scopes, meaning named permissions, are involved: those in the server's `WWW-Authenticate` challenge, and the `scopes_supported` field of its Protected Resource Metadata document. The challenged scopes MAY equal `scopes_supported`, be a subset of it, be a superset of it, or be some other collection that is neither a strict subset nor a superset. An MCP client MUST NOT assume any particular set relationship between the two. Lena should remove the membership check and accept the challenged scopes even when `scopes_supported` does not list them.